**Agent definitions and dynamic workflows: two dependencies on the server**

An agent definition sets the agent's model, system prompt and versions. On a self-hosted Claude Managed Agents server, some of its fields depend on the inference provider that the server uses. Dynamic workflows, a part of multiagent orchestration in which an agent hands work to other agents, have a different dependency: the server's settings can limit them or turn them off. Check both when you adapt an agent from the hosted guides.